**If all I add mid-loop is one user note, the Claude tool runner still records the tool call and its result around it, doesn't it?**

It doesn't. Modifying the messages inside the loop body counts as taking over message history for that iteration, however small the edit. The SDK tool runner (beta) then appends neither the assistant message nor the tool results from that turn, and the next request uses your state unchanged. With only your note added, the turn is missing from the conversation.

From that point, a valid conversation is your job. If you want the turn to count, append the assistant message and a tool result yourself, along with the note. If your aim is to discard the response and resend, omitting them is what you want.